**Finding the unpacked CLI after an upgrade**

Oskar ships an agent as a single executable with the Claude Code CLI embedded inside. His maintenance script looks for the unpacked copy under Claude Code's temp root, and it also deletes old copies so that a stale one is never run. After an upgrade the script finds nothing.

Version 0.3.309 of the Claude Agent SDK for TypeScript changed `extractFromBunfs()`, the function that extracts the embedded CLI. It extracts into its own per-user temp directory instead of Claude Code's temp root. The directory is `claude-agent-sdk-<uid>`, or `claude-agent-sdk` on Windows, and Oskar should point his script there.

The stale-copy cleanup is covered too. Since the same version, `extractFromBunfs()` reuses an already-extracted file only when its bytes match the embedded binary, and it replaces the file otherwise.